Whether a student already has a plan decides what happens when `/law-student:study-plan` runs without a flag in the claude-for-legal Law Student plugin from Anthropic. With no plan in place, the skill collects inputs, lays out the phases, schedules the opening two weeks day by day and saves `study-plan.yaml`, which is the `--build` route. With a plan in place, it goes back over `session_history`, revises `weekly_hours` and the priority of each subject, and schedules the next run of days, which is the `--update` route. These are two of the four flags of the `study-plan` skill, alongside `--status` and `--cram`.